**Q: My understanding is that the EasyPost plugin for Claude can track packages but has nothing for addresses. Do I have that right?**

Only the first half is right. The EasyPost plugin, listed in the Claude marketplace, has tools for both. Its address tools are `create_and_verify_address` and `get_address`, and its tracking tools are `create_tracker` and `get_tracker`. Each pair consists of a tool whose name begins with create and one whose name begins with get, and the address creation tool includes verification in its name. The plugin connects to your EasyPost account, and checking delivery status is one of the things you can ask Claude to do with it.